# Review comments: a hand-written retry loop around a Claude call in Ruby

A pull request wrapped an Anthropic Ruby SDK request in its own loop:

```ruby
anthropic = Anthropic::Client.new
message = nil
3.times do
  message = anthropic.messages.create(
    max_tokens: 1024,
    messages: [{role: "user", content: "Hello, Claude"}],
    model: :"claude-opus-5-6"
  )
  break
rescue Anthropic::Errors::APIError
  sleep 1
end
```

**Comment 1: the attempts multiply.** Each `create` call already retries up to twice by default, making three attempts. Three passes through this loop can therefore send nine requests.

**Comment 2: the rescue is too wide.** `APIError` is the parent of the errors raised for connection failures and for every 4xx or 5xx response. The SDK's own retry list is narrower: connection errors, timeouts, 408 Request Timeout, 409 Conflict, 429 Too Many Requests, and 5xx server errors.

**Comment 3: the loop ignores the server's signals.** When a response includes `x-should-retry` with `true` or `false`, the SDK lets that value decide in place of the status. For the pause between attempts, it honors `retry-after` or applies a short exponential backoff. A fixed `sleep 1` does neither.

**Requested change.** Delete the loop and raise `max_retries` for this one request:

```ruby
message = anthropic.messages.create(
  max_tokens: 1024,
  messages: [{role: "user", content: "Hello, Claude"}],
  model: :"claude-opus-5-6",
  request_options: {max_retries: 5}
)
```

If the team prefers to own the retry policy, it should construct the client as `Anthropic::Client.new(max_retries: 0)`, which replaces the default of 2 for all requests and leaves a single retry layer.